**Finding Claude's activity in the HubSpot audit log**

Someone checking HubSpot's audit log for Claude Tag's activity should look for a separate identity, because Claude does not connect under a team member's credential. That separate identity is the HubSpot private app created to supply the token for the Claude Tag HubSpot connector. In the audit log, the app stands on its own.